`workflow_run.created` and `workflow_run.status_ended` bracket a workflow run, one execution of an agent-written program, in Claude Managed Agents (beta). The first supplies the `workflow_run_id` (prefix `wrun_`), `name`, `description` and `phases`, whose entries have a `wrph_` ID, a name and a description that can be `null`. The last reports the ending in `result`:

```json
{
  "type": "workflow_run.status_ended",
  "id": "sevt_01ghi...",
  "workflow_run_id": "wrun_01J8XkN5uT3vHpLqRfWdY2",
  "result": { "type": "completed" },
  "processed_at": "2026-10-09T14:09:12Z"
}
```